Skiers ask a resort's chat assistant which lifts are open, and the backend assumes that every reply carries a lift-status lookup to run. Since the move to Claude Opus 5.6, the handler sometimes crashes looking for a call that isn't there.

Claude Opus 5.6 rejects forced tool calls in the Messages API, so the assistant now sends `tool_choice` type `auto`. With `auto`, Claude Opus 5.6 might not call the tool, and the response then contains no `tool_use` block, the content block that carries a tool call. The backend needs a branch for that case, and the prompt should say when the lookup applies.

If the resort's tools use strict tool use (`strict: true`), two more jobs follow. The code has to handle output that fails the tool's schema, and nonstandard schema keywords should be removed from the tool definitions.